**Is `temperature: 1.0` safe to leave in, since it's the default?**

Upgrading to Claude API version `2026-10-21`. Our wrapper always sends `temperature` at 1.0. Harmless, right?

**Answer:** It will fail. Under `2026-10-21`, including `temperature`, `top_p`, or `top_k` in a request produces a 400 error whatever the value, and the default value gets no exception. This holds for Messages requests and for Message Batch requests, so take all three sampling parameters out of both. The latest major versions of Anthropic's SDKs and the `ant` CLI have dropped the three parameters too. A valid request looks like this:

```bash
curl https://api.anthropic.com/v1/messages \
  -H "x-api-key: $ANTHROPIC_API_KEY" \
  -H "anthropic-version: 2026-10-21" \
  -H "content-type: application/json" \
  -d '{
    "model": "claude-opus-5-6",
    "max_tokens": 1024,
    "messages": [{"role": "user", "content": "Hello, Claude"}]
  }'
```